After prototyping a greenhouse climate advisor against the Claude API, a horticulture supplier decides to run production on Claude Platform on AWS. The developer worries that the packaged growing-zone playbook will need a whole new integration.

The playbook is an Agent Skill, a folder of instructions and resources Claude uses when relevant, and the Claude API's Skills details also apply on the cloud platforms that offer Skills. Requests still list `type` and `skill_id` in `container.skills` and still need the code execution tool. Exceptions lie in sharing scope and in each platform's availability, so both deserve a check before launch.

Skills are stable on Claude Platform on AWS, Claude Models on Google Cloud (Anthropic managed) and Microsoft Foundry (hosted on Anthropic). Foundry shows how platforms differ: it supports Skills only on deployments hosted on Anthropic, and it lacks the version download endpoint `GET /v1/skills/{skill_id}/versions/{version}/content`.